`client.post()` sends a POST request to a path that you supply, which lets the Anthropic Rust SDK (in beta) call Claude API endpoints that it has no method for. The client also offers `get()` and the other HTTP methods for the same purpose. In the example, `json_body()` attaches the request body and the result is read into a `Value`. The path `/v1/widgets` only illustrates the pattern.

```rust
let body = json!({ "name": "my-widget" });
let widget: Value = client.post("/v1/widgets").json_body(&body).await?;
```